The MDM delivery model for Claude Desktop puts an organization's whole configuration into one deployable profile. MDM (mobile device management) is the tooling that pushes settings to managed devices. An administrator authors the full configuration inside the Claude Desktop app, exports it as a profile, and rolls it out across the fleet with Jamf, Intune, Group Policy, or any other MDM. Because the profile carries the complete configuration, each device it targets ends up with identical settings.